**Preparing a 1:1 with Common Room's manager-report skill: a checklist**

The manager-report skill in the Common Room plugin has Claude assemble a briefing on a single rep before a manager's 1:1 meeting.

- **Identify the rep.** When the manager gives a name, Claude runs `groupBy: ["rep"]` on the team and reads `repId`. A team named in shorthand is matched against the list of Personas with abbreviations allowed, so "BDR" finds "Business Development Representative". A play mentioned by name is looked up as objectType `Segment` with a `stringFilter` on `segmentName` using `like`. Near-duplicate names are common, so Claude asks which one is meant or says which it used.
- **Get the rep's numbers.** Rows from an earlier team snapshot are reused if available. Otherwise the snapshot queries run with `memberIds: [rep]`.
- **Build the trend.** It spans the last 8 weeks, with missing weeks filled with 0 and listed oldest first.
- **Find the top plays.** These come from `records` by `["segment"]` with `repMetrics: ["recordsActioned"]` over the last 4 weeks.
- **Pull five recent actions,** with names and titles.
- **Check for misleading numbers.** A rep with no actions in the 8-week context before the last two weeks is called "new or returning" and is not flagged for low figures. A large `tasksOpen` total often reflects whole segments assigned automatically, so a backlog is flagged only when it grows week over week while tasks done fall. A value above 10× the rep's own weekly average usually signals bulk or automated activity and carries the note "verify before reading as performance".

The finished briefing shows the rep's numbers beside their previous period, the trend in one line, top plays, the recent actions, the applicable coaching flags, and 2–3 talking points drawn from the numbers.